**I'm building a picker that shows users the files they can attach to a Claude request. Can I assume everything the list call returns is still usable?**

No. In the Files API, a file that has reached its `expires_at` timestamp keeps appearing in list responses for up to 30 days, and its metadata (`GET /v1/files/{file_id}`) stays readable during that window with `expires_at` in the past. A Messages request that references such a file fails before inference.

Filter on your side by comparing each file's `expires_at` to the current time. A `null` value means the file has no expiration. To clear an expired entry without waiting out the 30 days, call `DELETE /v1/files/{file_id}`, which removes its metadata immediately.